A waste recycling company plans its labeling tool in two phases: first a dashboard that reads the budget categories defined in Claude Enterprise, then, next quarter, a job that writes budget codes. The developer intends to request read access now and upgrade the same credential later.

That upgrade isn't possible. The tool uses the project tag endpoints (beta), which manage labels on claude.ai projects such as `cost_code` set to `CC-4410`. They take an Enterprise Admin API key, and the scope depends on the HTTP method:

- `GET` requests need `read:project_tags`.
- `POST` requests need `write:project_tags`.

A scope can't be added to an Admin API key after it exists. If one key is meant to serve both phases, the developer asks the primary owner, who creates the key in claude.ai, for both `read:project_tags` and `write:project_tags` at creation.